From 500 to 3,000 characters is the best length for the instructions that define how a Claude Code plugin agent behaves, though anything from 20 up to 10,000 characters is valid. Those instructions should make the responsibilities, the process and the output format clear. They are the agent's system prompt, taken from the body of its Markdown file, and the figures are the ones given by the agent-development skill in the plugin-dev toolkit.